**When Claude Code can't renew a saved claude.ai login**

A saved claude.ai login in Claude Code is renewed by presenting a stored refresh token to the OAuth service. If the service refuses that token, the renewal fails. Another saved credential may take over at that point, and if none does, Claude Code halts model requests. What you see is `Login expired · Please run /login`, or sometimes the variant `Login expired · Sign in again to continue`. In either wording the remedy is a fresh sign-in with the `/login` command.